`container` and `mcp_servers` are request fields whose key contents a message thread (beta) does not retain. The Claude Messages API keeps the thread's conversation on the server for a short time, yet it stores no MCP server URL, no MCP token and no container `id`. A thread that relies on either field therefore includes it on the create request and again on each continue request. This differs from `system` and `tools`, which are sent only at creation.